**I made a self-hosted environment in Claude Managed Agents and generated its key, and I expected tools to just start running. Did I miss a step?**

Yes, the worker is missing, and running it is your job. In a `self_hosted` environment tools execute on your infrastructure, and Anthropic never connects into your network. A process on your side has to poll Anthropic's work queue and carry out the work.

There are two ways to run one. The primary path is the SDK's `EnvironmentWorker`, whose `.run()` method polls, dispatches and executes tools until it is cancelled. The alternative is the CLI:

```
ant beta:worker poll
```

Provide the key you generated as `ANTHROPIC_ENVIRONMENT_KEY`. Sessions then reference the environment through `environment_id=env_...`, the same as for a cloud environment.